Bundles are how Claude Tag packages a team's tools for Claude in Slack. Each one has a name and holds access such as connectors, repositories, plugins, credentials and domains. Instructions for Claude can be included, but they are optional. Once the Bundle is attached to a Slack channel or workspace, Claude can work with that access there. The Claude Tag API, which attaches Bundles and changes parts of them, is in beta and is available only to Claude Enterprise organizations.